No error appears anywhere, yet Mei's pilot devices at a veterinary chain show a device-code sign-in where she expected the company login page. In her device management console she had entered the client ID and the issuer as tidy separate fields.

Those fields belong to `bootstrapOidc`, the Claude Desktop key that describes the OpenID Connect identity provider used to sign in to a bootstrap server, the HTTPS endpoint that returns each user's configuration. In an MDM profile, this key must be written as one JSON string. Separate values such as `bootstrapOidc.clientId` do not work, and the app silently uses the device-code sign-in instead.

Mei removes the separate entries and gives `bootstrapOidc` a single string value containing this text, with her own values in place of the placeholders:

```json
{"clientId":"YOUR_CLIENT_ID","issuer":"https://idp.example.com","scopes":"YOUR_SCOPES"}
```